An internal dashboard at a pool-service route planner has a "replay failed call" button, and a support engineer is about to press it on a request that failed five minutes ago. That request was renewing one pool company's Claude credentials.

The call should stay unreplayed until someone knows how it failed. The planner uses Linked billing, part of Claude Platform OAuth, a Beta Service whose behavior can change. Each refresh at `auth.claude.com` replaces the refresh token that the app sent, and a request that looked failed might have been used anyway. If a replaced token arrives again after 30 seconds, the response is `invalid_grant` and the connection (the record tying the customer's Claude organization to a user profile) ends. Every token is revoked, the pool company shows as **Unlinked**, and nothing can bill it until it links again.